`sources.reply_mode` is a read-only attribute of the `anthropic_beta_claude_tag_slack_channel` data source in the Anthropic Terraform provider, which is in public beta. It gives the settings level that the reply mode, meaning how Claude takes part in a Claude Tag Slack channel, comes from. When the channel stores a reply mode, it names the channel. With `include_inherited=true` and no stored mode, it is `default`.

```hcl
data "anthropic_beta_claude_tag_slack_channel" "example" {
  id                = "slch_..."
  include_inherited = true
}

output "reply_mode_level" {
  value = data.anthropic_beta_claude_tag_slack_channel.example.sources.reply_mode
}
```